# Decision Guide: Product Launch Metrics or Retention Metrics?

Anthropic's marketing plugin has a campaign-plan skill, invoked with `/campaign-plan`, that generates a campaign brief including success metrics. It offers metric lists for five types of campaign, namely awareness, lead generation, product launch, retention/engagement and event/webinar. The product launch and retention/engagement lists share one metric name, and this guide separates them.

**If the campaign introduces a new product, use the product launch list.** Adoption of the product is measured by signups or trials. Activation rate looks at users who complete the key first action. Earned media hits are counted as media coverage, and social buzz means mentions, shares and an engagement spike.

**If the campaign aims to retain or engage customers, use the retention/engagement list.** Churn rate change shows improvement in customer retention. Engagement rate measures interactions with campaign content. A change in NPS (Net Promoter Score) or CSAT (customer satisfaction score) shows satisfaction improvement. Upsell/cross-sell revenue is the measure of expansion revenue.

**If feature usage matters, either list covers it.** Feature adoption appears in both. For a launch it means usage of the specific launched features, and for retention/engagement it means usage of the promoted features.

**After the brief arrives, choose a next step.** The skill instructs Claude to present the full brief with clear headings and formatting and then to ask:

> "Would you like me to:
> - Dive deeper into any section?
> - Draft specific content pieces from the calendar?
> - Create a competitive analysis to inform the messaging?
> - Adjust the plan for a different budget or timeline?"

A user who wants more detail on the chosen metrics would pick the first option.